Go code that works with the Model Context Protocol (MCP) got two separate additions from Anthropic's Go client library in 2026. Tunnel support, under the name MCP Tunnels, shipped on 2026-07-16 in Anthropic Go SDK 1.58.0. Helpers for MCP tools were the earlier addition, delivered on 2026-05-06 as part of release 1.41.0.